A freelance contractor building a help widget for a furniture retailer has been handed two values by the client, a key and a token, and needs to know where each belongs in the Zoom setup. The Cobrowse SDK API reference in the partner-built Zoom plugin for Claude lists both as options of the config object passed to `new ZoomCobrowse(config)`.

| Option | Type | Description |
|---|---|---|
| `sdkKey` | string | Your SDK Key |
| `token` | string | JWT token |

The SDK Key goes into `sdkKey` and the JWT (JSON Web Token) goes into `token`. Both are strings, so neither is wrapped in an array or an object. With those two set on `config`, the contractor initializes the Zoom Cobrowse SDK:

```javascript
const cobrowse = new ZoomCobrowse(config);
```